C++ code that uses manual closed captions or live transcription in the Zoom Windows Meeting SDK requires two include lines. According to the captions guide in the Zoom plugin for Claude, found in Anthropic's knowledge-work-plugins repository, one brings in the meeting service interface header and the other brings in the closed caption interface header from the meeting service components folder. The exact names are these:

```cpp
#include <meeting_service_interface.h>
#include <meeting_service_components/meeting_closedcaption_interface.h>
```